# How to replay saved Claude Mythos 5.2 conversations for evaluation

An evaluation harness often loads stored Messages API conversations and continues them. On Claude Mythos 5.2, results are comparable only if the saved `thinking` blocks, which carry earlier reasoning, reach the model intact.

1. **Record the account with each conversation.** The API drops Claude Mythos 5.2 thinking blocks that a different account produced. Send each replay through the originating account or one linked to it.

2. **Load every block.** Return `thinking` blocks exactly as received on each turn. A loader that skips empty blocks breaks this rule, because empty ones have to go back as well.

3. **Add to the end only.** The new evaluation turn goes after the saved history, which also keeps the prompt cache warm.

```python
messages = list(saved_messages)
messages.append({"role": "user", "content": next_turn})
```

4. **Leave the prefix alone.** The rule for Claude Fable 5.2 applies as written to Claude Mythos 5.2: an edit to an earlier message, a rebuilt `system` or `tools`, or client-side compaction invalidates the thinking blocks that come after the change. Resending such a block gives a 400 error, or the API drops the block if `prefix_mismatch_behavior` is `"drop_block"`.

5. **Test the harness itself.** Because it assembles `messages`, run it against `claude-mythos-5-2` and resolve each `prefix_binding_mismatch` entry before trusting its scores.

6. **Measure again.** Numbers collected on Claude Mythos 5 are out of date after the move. Re-run the effort sweep across effort levels and set fresh cost and latency baselines. Review reused system prompts, skills and other instructions against the guidance on prompts and harnesses designed for earlier models.